# How to Train a veloVI Model and Store Its Estimates

These steps follow the veloVI reference in the scvi-tools skill of Anthropic's bio-research plugin (knowledge-work-plugins repository). veloVI is a deep learning method for RNA velocity, which models spliced and unspliced RNA. The code assumes `import scvi`, `import scvelo as scv` and `import scanpy as sc`.

**1. Load the counts.** Read velocyto output with `scv.read("velocyto_output.loom")` or kb-python output with `sc.read_h5ad("adata.h5ad")`, assigning either to `adata`. The counts sit in the `spliced` and `unspliced` layers. When a loom file (loaded as `ldata`) is separate from a processed h5ad file, combine them with `adata = scv.utils.merge(adata, ldata)`.

**2. Preprocess.** Filter and normalize, keeping 2,000 top genes with a minimum of 20 shared counts. Then compute moments, which the reference includes for comparison with scVelo.

```python
scv.pp.filter_and_normalize(adata, min_shared_counts=20, n_top_genes=2000)
scv.pp.moments(adata, n_pcs=30, n_neighbors=30)
```

**3. Register the layers and train.** Training runs for up to 500 epochs, with early stopping and a batch size of 256. The last line plots the training history as a check.

```python
scvi.model.VELOVI.setup_anndata(
    adata, spliced_layer="spliced", unspliced_layer="unspliced"
)
vae = scvi.model.VELOVI(adata)
vae.train(max_epochs=500, early_stopping=True, batch_size=256)
vae.history["elbo_train"].plot()
```

**4. Save the outputs.** Each of the three calls uses 25 samples. Latent time goes into `obs`, while velocity and the expression fit go into `layers`.

```python
adata.obs["veloVI_latent_time"] = vae.get_latent_time(n_samples=25)
adata.layers["veloVI_velocity"] = vae.get_velocity(n_samples=25)
adata.layers["veloVI_expression"] = vae.get_expression_fit(n_samples=25)
```